A short prompt for an agent fits on the command line, with no file or stdin body. In Anthropic's `ant` CLI, a value such as `'{type: user.message, content: [{type: text, text: "Summarize X"}]}'` is passed through `--event` on `ant beta:sessions:events send`, alongside `--session-id "$SID"`. Anyone wanting to watch the Claude Managed Agents session live must have the stream open before that send. Otherwise the events' text can be read back afterward:

```sh
ant beta:sessions:events list --session-id "$SID" --transform 'content.0.text' -r --format json
```